**Can switching off the Compliance API affect Admin API calls?**

*These are two different APIs, so I figured disabling the Compliance API couldn't touch our Admin API integration. We read plugins and connector requests with a key that has `read:compliance_org_data`. Are we safe?*

No, that integration will be affected. For as long as the Compliance API is off, keys can't use the `read:compliance_org_data` scope to read plugins, connectors, or connector requests through the Admin API. The calls go to the Admin API, but this scope's access to that data depends on the Compliance API being on.

The restriction lasts only for the off period. Once someone turns the **Compliance API** toggle back on, keys can read plugins, connectors, and connector requests again.